Short on time before a demo, Aisha, a team lead at a travel booking firm, has an idea. She knows that credentials kept on her company's proxy are saved on claude.ai as `secret:` followed by an id. The custom connector form shows her no option for this, so she considers typing `secret:example-api-token` straight into the value field.

That workaround fails. When the form doesn't show the **Use secret references from your self-hosted agent proxy** checkbox, text typed into the value field is saved as the secret itself, not as a pointer to an entry in the self-hosted Agent Proxy's secrets file.

Aisha should leave `secret:<id>` out of that field and do two things. She checks that an Agent Proxy key exists, and she asks someone with permission to manage the whole organization to save the credential.